**Decision guide: what quote-build does in each rate state**

The quote-build skill in the Claude for Manufacturing plugin needs labor, burden and margin rates to finish a cost buildup, its itemized derivation of a make-to-order price. The questions below follow the lookup order defined under "Resolving a rate" in the plugin's `shared/secret-config.md`, and they are asked separately for each rate.

**Is the `MFG_*` variable for this rate set?** If so, it takes precedence and the lookup ends.

**Does the plant profile hold a confirmed rate?** With no variable set, the confirmed value is used.

**Does the profile hold a marked placeholder?** This is a figure entered at onboarding with its assumption noted, because whoever answered did not know the true value. Claude goes ahead and prices on it, putting "placeholder rate — not confirmed" on the sheet and on every line the rate touches. The figure counts as the plant's own until replaced, because the plant provided it and has seen it.

**Is there nothing at all?** The line is blocked. Claude is told not to fill the gap with a plausible rate. It builds as far as the point where the rate is needed, then states which rate is missing and which lines are held up. The skill's reason is that a quote built on an invented burden rate "is wrong in a way nobody will catch until the job runs."

**May a total or unit price be shown while a required rate is unset?** Neither may appear, whether derived from standard cost or from price history. Multiplying standard cost or last year's sell price by the quantity reaches a price by a side door, and a number that gets onto the page becomes the number quoted. Asking for "just a ballpark" meets the same refusal.